**Decision guide: which kind of Claude artifact fits the work?**

An artifact is something Claude builds that opens beside the conversation. Claude has named kinds of artifacts for common work, and a custom option for everything else. Start with what the finished thing must do.

*Will several people write in it at once?* Choose Claude Docs. It is best for a document that you, your teammates and Claude all write in at the same time.

*Will you stand up and present it?* Choose Claude Slides. It builds a deck from your conversation, lets you edit one slide at a time, and lets you present from inside Claude.

*Do you have data and a quick question about it?* Choose Claude Data, available on paid plans. It gives you a dashboard of charts and numbers from your data and suits quick, exploratory questions.

*Does the idea need movement to be understood?* Choose Claude Motion, which is in beta on Team and Enterprise plans. It is best for an animated explainer, an animated chart or a product walkthrough.

*Does none of the named kinds fit?* Claude Design, Claude Sheets and Claude Whiteboards are also named kinds, so check them too. If the work still fits none of them, ask for a custom artifact, such as an interactive tool or an intake form.

You do not have to make this choice yourself. You can name the kind in your request, as in "Make this a Claude Slides deck," or you can describe the work and let Claude pick the kind that fits the task.